Librarians at a county branch use a Claude API assistant to place holds on books. The logs show three odd kinds of call: a copy count sent as text where the schema wanted a number, a "priority" field that the schema never defined, and a pickup branch missing from the allowed list. The developer has been patching each one with cleanup code.

One tool setting, `strict: true`, bears on all three. Wrong parameter types usually point to an ambiguous schema, invented parameters come from over-generation when strict mode is off, and missing strict mode is one likely cause of values outside an enum (the schema's list of allowed values). Add `strict: true` to the hold tool's definition. The setting can be added only when the schema falls within strict mode's supported subset. For the type and enum problems, `input_examples` is the alternative.